Claude Opus 5.5 was the cheapest of three orchestrators directing Claude Sonnet 5.5 subagents on Anthropic's internal defect-search benchmark on Claude Managed Agents. It averaged $139 USD per run with a mean F1 of 0.831, not measurably different from Claude Fable 5.2 (0.833, $165 USD, pre-release) or Claude Fable 5.1 (0.825, $172 USD). Compared with Claude Opus 5.5 working alone, the pairing cost 31% less than `medium` effort at about the same score, and 41% less than `high` effort while scoring 1.9 points lower.